**Q: Our sales data lives in a SaaS product whose maker runs a remote MCP server. Do I have to rebuild their tools myself for Claude, or can Claude Platform connect to theirs?**

Claude Platform can connect to it. Use the Anthropic MCP connector API, which is how developers give Claude access to third-party remote MCP servers. A remote MCP server is a service that a company has deployed to provide remote access to services and tools through the MCP protocol.

One condition applies: connect only to servers you trust. Review the vendor's security practices and terms first. After that, read the server's documentation, make sure you have the necessary authentication credentials, and follow the connection instructions that the vendor provides.